`usage.server_tool_use` is the object in a Claude API response that reports server-side tool usage next to the token counts. For the web search tool it holds `web_search_requests`, and for the web fetch tool it holds `web_fetch_requests`. A response with one web search reports usage like this:

```json
{
  "usage": {
    "input_tokens": 105,
    "output_tokens": 6039,
    "cache_read_input_tokens": 7123,
    "cache_creation_input_tokens": 7345,
    "server_tool_use": {
      "web_search_requests": 1
    }
  }
}
```